`"speed": "fast"` is the setting that enables fast mode for an agent in Claude Managed Agents, which is in beta. It is written in the agent's `model` object, so the model has to be passed as an object and not as an ID string. The chosen model must be one that supports fast mode on Claude Managed Agents, and fast mode comes with premium pricing. An example `model` value for Claude Opus 5.5:

```json
{"id": "claude-opus-5-5", "speed": "fast"}
```